A two-person engineering team has a whiteboard full of plans for squeezing long work histories into a model's limited window. One of them asks whether they need to build all this themselves.

OffDeal's engineers were at the same point. Anthropic's case study says the investment bank was investigating custom compaction, auto-summarization and structured note-taking when it came across an early blog post about the Claude Agent SDK, a collection of tools for building agents on top of Claude Code. CEO Ori Eldarov saw a parallel: "It seems like this is a solved problem with coding when you're traversing super large codebases. How different is really traversing a bunch of files on different buyers from that?" The Agent SDK's built-in context management includes subagent orchestration (coordinating helper agents) and automatic compaction (condensing accumulated context). With those, OffDeal stopped building workarounds and focused on banking workflows.